Zero data retention (ZDR) does not cover Claude Managed Agents, which is a beta feature. One exception exists: self-hosted Managed Agents under Legacy ZDR. Sessions in Managed Agents are stateful resources, and the transcript of a session persists until you delete it. Removing a stored transcript is therefore an action that the developer takes.